Reasoning doesn't always disappear when a Claude model is told not to think. Some models work through the problem in the answer itself, writing out steps that would otherwise have been thinking tokens. A test that records only seconds won't show that shift, while a count of output tokens will. For this reason, anyone evaluating the Claude API's thinking-off setting as a latency lever watches output tokens as well as time.